An eval case for a Claude app must hold everything that the entry point (the function, endpoint or script under test) consumes, and no particular schema is forced on it. Frequently a prompt string is enough. Other cases add attached files or images such as a PDF, user metadata or a profile, summarized memory of prior conversations, or a conversation prefix. For an agentic environment, a case can include a path to a docker image or a workspace for the agent to run in.